# How to review an existing commerce agent with `/review-commerce-agent`

The commerce-builder plugin for Claude Code, from the GitHub repository anthropics/commerce-agents, includes a command for teams that already have a shopping or merchant agent running or under construction. `/review-commerce-agent` maps that agent, compares it row by row with the `anthropics/commerce-agents` reference, and converts the rows you choose. Use it to review an existing agent, assistant or chatbot, or to bring its latency, cost, UI or safety in line. It is not the command for starting a new agent.

**1. Install the plugin.**

```bash
claude plugin marketplace add anthropics/commerce-agents     # or the path of a local clone
claude plugin install commerce-builder@claude-commerce-agents
```

**2. Run the command.** Its argument is where the agent's code is and, if you know, what prompted the review. If there is no agent to read, the command stops and suggests `/scaffold-commerce-agent`.

**3. Read the map (Step 1).** The reference is the current repo when `shopping-agent/core/shopping_agent/backend.py` exists, and a clone otherwise. The agent is the path you gave; without one, it is the code that builds the model request. Claude is told to write one line per map row, citing the file and line that shows it, to hold comparisons until Step 3, and to show you the map in chat before continuing.

**4. Check the record (Step 2).** The map goes into your project's `CLAUDE.md` under `## Commerce agent decision record`, using the fields `/scaffold-commerce-agent` writes. `/add-commerce-flow` and `/author-commerce-evals` read it later. It names the auth mechanism and never holds a credential.

**5. Decide whether to convert.** Step 3 produces the conversion table, and a review alone ends at that point. Step 4 converts the rows you pick.